**Beyond the status, what detail does the OAuth credential check return? I'd like to log something useful.**

Calling `mcp_oauth_validate` on an `mcp_oauth` vault credential in Claude Managed Agents (beta) returns a `vault_credential_validation` object. It carries `credential_id`, `vault_id`, `validated_at`, `has_refresh_token`, `status`, `mcp_probe` and `refresh`:

```json
{
  "type": "vault_credential_validation",
  "credential_id": "vcrd_01ABC...",
  "vault_id": "vlt_01XYZ...",
  "validated_at": "2026-04-29T17:12:00Z",
  "has_refresh_token": false,
  "status": "invalid",
  "mcp_probe": {
    "method": "initialize",
    "http_response": {
      "status_code": 401,
      "content_type": "application/json",
      "body": "{\"error\":\"invalid_token\"}",
      "body_truncated": false
    }
  },
  "refresh": {
    "status": "no_refresh_token",
    "http_response": null
  }
}
```

For logging, the last two fields hold the detail. `mcp_probe` shows which MCP handshake step failed, here `initialize` with a 401. `refresh` reports how the attempted refresh turned out, here `no_refresh_token`. Its nested `status` is distinct from the top-level `status`, which tells you what to do next.